A newsroom's editors need Claude Opus for long features, yet their spend climbs because many leave the thinking setting at its highest for every request. Gwen, the Claude Enterprise admin, wants to keep the model and rein in the setting.

That setting is effort level, how much thinking Claude applies to each response, and admins can cap it. At Organization settings > Roles > select a role > Models tab, Gwen sets the maximum effort level that members of the role can select per model. She can also set an effort cap for the whole organization, which is the highest level any role can allow.

If a member has multiple roles, the highest effort cap across those roles wins. Caps are enforced across most products, including chat, Claude Cowork, and Claude Code (CLI 2.1.199 or later), but Claude in Chrome and Claude Security don't support them yet.